A developer maintains a bot that migrates old billing code for a logistics company. Claude Sonnet 5 handles the edits quickly, but it sometimes starts down a poor plan, so she has been pasting transcripts into a stronger model by hand. The advisor tool in the Claude Messages API, in beta, replaces that routine: the executor (the model doing the task) consults a stronger advisor model in the middle of generation. Its entry in `tools` needs three fields. `type` must be `"advisor_20260301"`, `name` must be `"advisor"`, and `model` holds the advisor's model ID. In the Python SDK:

```python
client = anthropic.Anthropic()

response = client.beta.messages.create(
    model="claude-sonnet-5",
    max_tokens=16000,
    betas=["advisor-tool-2026-03-01"],
    tools=[
        {"type": "advisor_20260301", "name": "advisor", "model": "claude-opus-5-6"}
    ],
    messages=[{"role": "user", "content": "Plan and migrate the invoice module."}],
)
```

None of the three has a default, and only `model` is hers to choose.